`user-added`, `user-removed` and `user-updated` are the user events of the Zoom Meeting SDK Web Component View, and each delivers an array as its payload. `user-added` holds users who joined, `user-removed` holds users who left, and `user-updated` holds users whose properties changed. The partner-built Zoom plugin in anthropics/knowledge-work-plugins shows a `user-added` handler that loops with `payload.forEach` and reads each user's `displayName`.

```javascript
client.on('user-added', (payload) => {
  payload.forEach(user => {
    console.log('Name:', user.displayName);
  });
});
```